**The dependency bot installed something odd**

An agent that upgrades packages for a mobile banking-app team pulled in an unfamiliar library. The on-call engineer paused it, and ninety seconds later the session still reads `pausing`. He wonders whether to keep waiting.

He shouldn't. On a self-hosted Claude Managed Agents server, a pause doesn't always stop the sandbox, where the session's code runs. Compromised code can freeze the sandbox's worker and carry on with the sandbox's network access. Two conditions call for stopping the sandbox by hand: you suspect that it's compromised, or its session is still `pausing` after a minute. Either one is enough, and this engineer has both.

The manual stop needs an administrator's credential and a terminal, set up the same way as for pausing an agent.